**I drew some fan art for a mug, and I have a shirt idea with a line I think comes from a song. Is there anything in Claude's Print on Demand Listings for Etsy plugin that looks at whether I can sell these?**

That is the situation the plugin's `check-design-rights` skill is meant for: a seller asking whether they can sell a design, a quote or fan art. The skill examines a print on demand design or quote for five kinds of content, namely brands, characters, song lyrics, teams and famous people. Your fan art and your possible lyric both fall within what it looks for. The check is intended to happen before you list the item on Etsy.